**Q: I changed `sshTransport` in Claude Desktop a few minutes ago, but my open remote session still seems to be on the old client. Did the change fail?**

A: An open session isn't evidence either way. `sshTransport` (Claude Desktop 1.52386.0 or later) selects whether the device's OpenSSH client or the app's built-in SSH client makes the connection, and a change to it applies only to new connections. An SSH remote session that is already connected keeps the client it started with. For example, a session opened under `builtin` stays on the built-in client after you switch the value to `system-openssh`. Test the new value with a new connection.